**Q: I figured we'd finish planning our modernization first and only then ask infra and security for what we need. Sound right?**

Anthropic's guide "How to prepare for AI-driven code modernization projects" (September 2026) advises starting sooner. Much of Step 4, putting the prerequisites in place, runs through teams outside the modernization: platform or infrastructure for the host, QA or release engineering for test capacity, and security and compliance for approvals. Each of those teams often has its own backlog or approval process. The guide therefore says to open the conversations as soon as you have identified the requirements, often while Steps 1 through 3 (defining the target, the certificate of conditions changes must meet, and the promotion policy for review) are still underway.